**Which PHP SDK release first changed over to API version `2026-10-21`?**

Consider a project that still runs a pre-1.0 release of the Anthropic PHP SDK. Its Claude API requests do not use API version `2026-10-21`, and this SDK changes API versions through an upgrade to a new major version. The earliest release whose requests carry `2026-10-21` is version 1.0.0.